How a company really speaks to customers shows up in its sales calls, and the language patterns of top performers define an implicit brand voice. Calls carrying the tags "won" or "closed-won" count as successful brand application, and calls labeled "demo", "discovery" or "closing" are worth pulling as well. These are the call-search patterns for Gong transcripts in the discover-brand skill, which belongs to the Brand Voice plugin from Tribe AI for Claude Cowork.